`ANTHROPIC_AWS_WORKSPACE_ID` is the environment variable that gives a workspace ID to `AnthropicAws`, the Anthropic TypeScript SDK client that connects to Claude Platform on AWS. It is one of two ways to supply the value, the other being `workspaceId` passed to the client's constructor. The client is available in beta and is distributed in its own package:

```bash
npm install @anthropic-ai/aws-sdk
export ANTHROPIC_AWS_WORKSPACE_ID="<your workspace ID>"
```

Amazon Bedrock is a different platform, served by the clients in `@anthropic-ai/bedrock-sdk`.